A game studio's modding assistant lets Claude open dialogue files, and some of them run to enormous lengths. The developer wants to cap how much text comes back whenever Claude looks at one of these files.

Claude Platform's text editor tool offers an optional `max_characters` parameter that controls truncation when viewing large files. It goes in the tool definition within the Messages API request, shown here in Python:

```python
{
    "type": "text_editor_20250728",
    "name": "str_replace_based_edit_tool",
    "max_characters": 10000,
}
```

The version matters. `max_characters` is compatible only with `text_editor_20250728` and later versions of the text editor tool, so a project that declares an earlier `type` has to move to a compatible one first. The studio's own code, which runs the `view` command, then truncates the file contents to the configured length before returning them.